Looking for the 1.x equivalent of the two prompt constants from the 0.x `anthropic` Python SDK turns up nothing, because none exists. This differs from a type such as `BetaBase64PDFBlockParam`, which lives on as `BetaRequestDocumentBlockParam`. The two constants were taken out with no successor, so every import and reference has to be removed instead of renamed. The names affected are `anthropic.HUMAN_PROMPT` and `anthropic.AI_PROMPT`.